**What the calendar invitation showed about invitees**

When the Claude Meetings assistant is started for a meeting, Anthropic's Compliance API notes what the meeting's calendar invitation indicated about the people invited. The result is expressed as `has_external`, `verified_internal`, `not_checked`, `unknown` or `unspecified`. This value describes the invitation and is separate from `attested_internal`, the boolean for what the member's app stated. It is stored in `invite_audience` on the `meeting_assistant_started` record returned by `GET /v1/compliance/activities`.